**What a 409 means on a retried Claude Tag Bundle request**

After a timeout or a 5xx error, a caller may not know whether a new credential or Bundle Domain (a rule that allows or blocks requests) was saved on a Claude Tag Bundle. Resending the request is permitted, and if the item had been stored, the retry is answered with 409. This retry behavior holds for two endpoints in the beta organization API, Create Bundle Domain and Create Bundle Credential.